A reply such as `[{"type": "text", "text": "Hello!"}]`, delivered as the `content` array of an `assistant` message, can come from a request with just one user turn. In Python that request looks like this:

```python
message = anthropic.Anthropic().messages.create(
    model="claude-opus-5-6",
    max_tokens=1024,
    messages=[{"role": "user", "content": "Hello, Claude"}],
)
```

It asks `claude-opus-5-6` to respond to a greeting, with `max_tokens` set to 1024. This is the basic request of the Claude Messages API, sent through the `messages.create` method of Anthropic's Python SDK.